**Q: Screenshot-heavy app on Claude Sonnet 4.5, served through Google Cloud on a regional endpoint. What should I plan for with Claude Sonnet 5.6?**

A: Four items apply to anyone coming from Claude Sonnet 4.6, 4.5, 4, or Claude Haiku 4.5:

- **Tokens:** Budget for more text tokens and more image tokens. Compared with Sonnet 4.5, the same text produces about 30 percent more tokens on Claude Sonnet 5.6, though the price per token is lower.
- **Coordinates:** Update any code that rescales image coordinates.
- **Capacity:** If you have a Priority Tier commitment, plan capacity without Priority Tier.
- **Endpoints:** Replace regional endpoints if you call the model through Claude Models on Google Cloud (Google managed).